**Q: If we stay on Enterprise Data Controls, bring our own encryption key and stop Anthropic's human review, haven't we basically rebuilt EFS?**

No, because the storage location hasn't changed, and that is the main thing separating the two. With Enterprise Data Controls, the workspace remains on Anthropic-managed storage. With Enterprise Frontier Safeguards (EFS, in beta), Sealed Safety Data is written to storage that you own, and that is why EFS counts as Zero Data Retention (ZDR).

The two settings you describe are real. On Claude Platform, an organization on Enterprise Data Controls can use a customer-managed key and can turn off Anthropic Human Review, and both give it additional control over its data. They don't move the workspace to customer-owned storage, so it still isn't on EFS.